Six rough categories help privacy counsel work out what a new regulation changes before researching its details: a baseline data-protection/privacy law, a sector-specific overlay, an AI-specific regime, a data broker/ad-tech regime, a breach-notification regime, and a cross-border transfer regime. Sorting a regulation this way is part of scoping the difference between it and what the team already complies with. The scheme comes from reg-gap-analysis, a skill in the privacy-legal plugin of Anthropic's claude-for-legal repository.